**The Claude Cookbook's all-three context demo (March 20, 2026)**

The Claude Cookbook's context-engineering notebook, published on March 20, 2026, ran a research agent on the Claude API with tool-result clearing, compaction and memory active together. Both triggers were set above the first batch of file reads, about 167K tokens. The second batch pushed context to about 330K. Clearing fired first, with keep=6 dropping the earliest reads and leaving about 210K, and compaction then fired on what remained. The tuning was for demonstration, so that all three features activated in one run, and was not a production configuration.

```python
COMBO_CLEARING_TRIGGER = 200_000
COMBO_COMPACTION_TRIGGER = 180_000
```